A software vendor sells a spreadsheet assistant to companies that each reach Claude through a different cloud. The product team wants a live panel that shows a short version of Claude's reasoning ahead of each formula suggestion, and they need to know whether they must hide the panel for some customers.

The feature they need is streaming thinking summaries, which shows a summary of Claude's thinking as it arrives and then the answer. It has stable status on each of these platforms:

- Claude API
- Amazon Bedrock
- Amazon Bedrock (bedrock-runtime)
- Claude Platform on AWS
- Claude Models on Google Cloud (Anthropic managed)
- Claude Models on Google Cloud (Google managed)
- Microsoft Foundry

A customer on any of them can get the panel with a supported model such as `claude-opus-5-6`. The request sets `display` to `"summarized"` in the `thinking` field, and the app renders `thinking_delta` events apart from `text_delta` events.